Log export stopped after Priya, an observability lead, split the configuration: the collector address stayed in the device policy, and a colleague set `OTEL_LOGS_EXPORTER` in the claude.ai console.

Claude Code v2.1.223 or later merges most managed `env` variables per key, but it treats telemetry variables as one unit that follows the highest managed source setting any of them. The unit covers:

- The `OTEL_EXPORTER_OTLP_*` exporter keys
- The `OTEL_LOG_*` content-capture toggles
- `OTEL_LOGS_EXPORTER`
- The beta tracing variables `ENABLE_BETA_TRACING_DETAILED` and `BETA_TRACING_ENDPOINT`

Server-managed settings (Team and Enterprise plans) outrank endpoint-managed ones, so that single console variable claimed the unit and the device's exporter keys no longer apply. The rule ensures an exporter endpoint from one source never pairs with credentials from another. Priya should keep all these variables in one source. Exporter configuration changes apply at the next launch.